For a company that has settled into stable, mature growth, terminal value in a DCF model can be found by multiplying final-year free cash flow by (1 + g) and dividing by the weighted average cost of capital minus g. The perpetual growth rate g is typically 2-3% and should stay no higher than GDP growth. `valuation-methodologies.md`, a reference of Anthropic's initiating-coverage skill in the equity-research plugin, names this the perpetuity growth method.